**"Resources" and "Resource Templates" in the MCP Inspector**

The MCP Inspector, a browser tool for testing a Model Context Protocol (MCP) server, shows the server's resources in two lists. "Resources" holds the direct, or static, resources, whose URIs don't change, such as `docs://documents`. "Resource Templates" holds the templated resources, which accept parameters, such as `docs://documents/{doc_id}`. Clicking any resource tests it and displays the exact response structure that the client will receive.